# How to take over a Claude Tag channel that someone already configured

Suppose a colleague set up Claude Tag in a Slack channel months ago, and the channel now has to move into Terraform. The Claude Tag API is in beta and limited to Claude Enterprise organizations. The order of these steps matters, because an early apply destroys values.

1. **Collect Slack's IDs.** The resource `anthropic_beta_claude_tag_slack_channel`, which handles a channel's setup, settings and removal, names its channel with Slack's own workspace ID and channel ID in the `slack` argument.

2. **Look up Claude Tag's ID when it's needed.** The data source with the same name accepts `find_one_by`, which resolves Slack's IDs to the channel's `slch_` ID. To check which channels a workspace has set up, read `anthropic_beta_claude_tag_slack_channels`.

3. **Import before applying.** For a channel that is already set up, the first apply clears any of `enabled`, `instructions`, `model`, `environment_id` and `guest_policy` missing from `settings`. The plan gives a warning but never shows the values at stake, and `ignore_changes` offers no protection on that first run. Importing reveals the stored values so that they can be kept. A workspace resource needs the same care, since its first apply always clears omissions.

4. **Copy each value worth keeping into `settings`.** Give `guest_policy` extra attention. The API represents it as an object, while Terraform uses another form, which the Terraform Registry page for the `anthropics/anthropic` provider documents. If the colleague chose `restrict` and the configuration drops it, Claude can end up answering while a Slack guest is in the channel.

5. **Apply** once the configuration declares every stored value that should survive.